While copying an example bot as a starting point, Kwame, an IT generalist at a nonprofit, notices an app ID typed straight into the JavaScript. He asks whether he should paste his own value in the same spot.

He should not. The Team Chat samples reference in the Zoom plugin for Claude warns that some Zoom sample chatbots may use deprecated patterns, and hardcoded credentials are one it marks "Don't Use":

```javascript
// Hardcoded credentials
const CLIENT_ID = 'abc123';
```

The replacement it marks "Use This" reads the value from an environment variable:

```javascript
// Environment variables
const CLIENT_ID = process.env.ZOOM_CLIENT_ID;
```

The same reference says all the samples use `.env` files with a similar structure, including entries such as `ZOOM_CLIENT_ID`, `ZOOM_CLIENT_SECRET` and `ZOOM_BOT_JID`. Kwame can put his client ID there and leave the code free of literal credentials.